In some organizations an admin controls which plugins people can add to Claude Cowork, and an HR user may find the one they wanted isn't offered yet. That doesn't block offer work: prompting Claude for a finalist's candidate email, filled offer fields, and screenshare deck still works with nothing installed. The step that can be skipped in this case is adding the Human Resources plugin.